Glovo in Claude, the Glovo plugin in the Claude marketplace, takes requests phrased in the user's own words. A person describes what they need, and the plugin's listing gives seven example categories to show the range: skincare, gifts, clothes, electronics, pet supplies, supermarkets and, as it puts it, "even flowers."